**Q: Can I change the keyboard shortcuts in Claude Code? If so, where does the config live, and do I have to quit and relaunch every time I tweak something?**

Yes, Claude Code's keyboard shortcuts are customizable. They are set in a keybindings configuration file stored at `~/.claude/keybindings.json`. You don't need to create it by hand: run `/keybindings` inside Claude Code, and the command creates the file or opens the one you already have.

No relaunch is needed. Claude Code detects changes to `keybindings.json` automatically and applies them without a restart, so you can edit a shortcut, save the file, and try the new key in the session that is already running.